A podcast editing platform has about 300 tools, and its developer wants Claude to find them as needed. She is unsure whether lookups should match naming patterns or read like plain questions.

The tool search tool on the Claude API offers both styles, each available on Claude 4.5 and later models such as `claude-opus-5-6`.

With the regex variant, `tool_search_tool_regex_20251119`, Claude writes a Python `re.search()` pattern. The pattern appears in the `pattern` field of the search call's `input` and can be at most 200 characters long.

With the BM25 variant, `tool_search_tool_bm25_20251119`, Claude writes a natural language query. It appears in the `query` field and can reach 500 characters.

Illustrative inputs for her catalog, regex first:

```json
{ "pattern": "export_.*_audio" }
```

```json
{ "query": "remove background noise from an episode" }
```

Code that records searches has to read the field belonging to the chosen variant.